Grace works in VS Code and has Claude Code subscribed to events from an MCP server that reports on her build jobs. Her builds often run past half an hour, and in earlier versions the subscription had ended by the time the result arrived.

Subscribing to events from MCP servers arrived in Claude Code 2.1.349 as an opt-in beta on Pro, Max and Ultra. Claude Code 2.1.352 then changed how long those subscriptions last: in Remote Control, VS Code and Claude Desktop sessions, they no longer end after 30 minutes. Because Grace's session is in VS Code, one of the three named surfaces, her subscription is not cut off at the 30-minute mark once she is on 2.1.352. The changelog names only those three kinds of session for this change.